**Q: What does `This session has no saved transcript` mean in Claude Code?**

You tried to attach to a stopped background session that had been backgrounded from another conversation before its first response finished. Claude Code v2.1.211 began refusing that attach with `This session has no saved transcript`.

Before v2.1.211, the same attach silently started a blank conversation under the same session ID, with no notice that the earlier conversation was missing. In v2.1.211, opening that session's row from agent view showed the refusal in the footer. Agent view is the research-preview screen, opened with `claude agents`, that lists background sessions, and attaching means entering a session's full conversation.